Nobody at a translation bureau remembers exactly which instruction packages have been uploaded for Claude. A hand-kept wiki table has drifted, and a new developer wants a script that reports only the bureau's own uploads.

Those uploads are custom Agent Skills, and the List Skills endpoint of the Claude API is the place to ask. It returns Skills from both sources: Anthropic Skills, which are pre-built and available to all users, and custom Skills, which are private to the workspace. An unfiltered call therefore covers both kinds.

The endpoint's `source` parameter filters the results by source, so the script can narrow the listing to custom Skills, or to Anthropic's pre-built ones for a different report. The two kinds also have different ID styles: short names such as `xlsx` for Anthropic Skills, and generated IDs such as `skill_01AbCdEfGhIjKlMnOpQrStUv` for custom ones.